String content and a single text block are equivalent under preserved thinking, the Claude API check (on models such as Claude Fable 5.2 and Claude Haiku 5.5) that requires the conversation before a replayed `thinking` block to match what produced it. A message sent as a plain string in one request may come back as one text block in the next. The Python diff script `prefix_diff.py` ignores that change, and its header lists smaller ignored cases too, among them one turn split into several messages.